**The streaming event loop in the Claude Managed Agents cookbooks**

Claude Managed Agents is Anthropic's hosted runtime for stateful, tool-using agents: an agent and a sandboxed environment are defined once and then run in sessions. In the anthropics/claude-cookbooks repository, the entry-point notebook for it is `CMA_iterate_fix_failing_tests.ipynb`. That notebook takes a buggy package with a failing test suite and gets it to green through a do → observe → fix loop, introducing agent, environment and session, file mounts, and the streaming event loop as it goes.

The loop is explained line by line there. It is then factored into a helper, `utilities.stream_until_end_turn`, which other notebooks import so that they need not repeat the `match ev.type:` block.

Two notebooks keep the loop inline. Agents with custom tools have to handle `requires_action` idle bounces as well as `end_turn`, and the helper does not cover those bounces.

The first exception is `CMA_gate_human_in_the_loop.ipynb`, which builds expense approval with a human in the loop around two custom tools, `decide()` and `escalate()`. Its topics are the custom-tool round-trip pattern, the `requires_action` idle bounce, and deduplicating parallel tool calls.

The second is `CMA_with_mongodb_atlas.ipynb`. Its fraud-review agent pauses on risky cases at the `requires_action` gate, and it writes its decisions and an append-only audit trail to the same MongoDB Atlas cluster. An auto-resolving gate is shown for CI and a webhook handoff for production. The notebook also covers three connection paths (host-side custom tool, self-hosted sandbox, self-hosted MCP) and four retrieval patterns (vector, full-text, RRF hybrid, `$graphLookup`).